Priya is writing a small Zoom app that has to fetch a list of accounts tied to one user. She guessed at a permission starting with `meeting:`, since the call sits among the meeting APIs, but she cannot find one that matches.

The partner-built Zoom plugin for Claude, in the anthropics/knowledge-work-plugins repository, includes an OAuth reference file, `granular-scopes.md`, that pairs each Zoom API endpoint with its granular scopes, the permission strings an app requests. Under Zoom Meeting, the PAC table holds a single endpoint, "List a user's PAC accounts", and its scopes carry their own `pac:` prefix. Three are listed:

```
pac:read:list_pac_accounts
pac:read:list_pac_accounts:admin
pac:read:list_pac_accounts:master
```

The first has no suffix, and the other two end in `:admin` and `:master`.